A frame in Inference hooks is what a Claude Enterprise organization's AI security server gets to inspect, and its contents depend on the type. Prompt frames and tool call frames expose message text, tool calls with their results, and text extracted from attachments. They never include system prompts, raw file bytes or raw image bytes. A file frame, used by the beta file checks, carries the file's metadata and sensitivity labels; the whole file is added only if an Owner turns on **Send file content**.